**Q: MCP server says `✘ Failed to connect`. Where's the reason?**

Claude Code reports it in three places. The failure detail consists of the HTTP status or error code, plus any error text the server returned.

```bash
claude mcp list
claude mcp get notion
```

`claude mcp list` appends the detail to the server's status line. `claude mcp get <name>` prints it on an `Issue:` line. Inside a session, the server's detail view in `/mcp` includes the same server-reported text in its `Issue:` row.

Expect some omissions. Claude Code redacts credential-like text from the detail and never includes the expanded server URL, because that URL can carry secrets. A different status, `✘ Connection error`, gets no appended detail at all.